Copying an unfinished async tool call's turns in after the summary won't let a fresh Claude API message thread take that call's later results, because such a thread doesn't track running calls. So when threshold compaction (beta) fires mid-call, skip the new thread. Keep the prior messages, place the `compaction` block behind them, and keep sending the `compact_20260112` edit. Start a thread again only at a subsequent block that contains a summary while no call is running. Until then, each request omits `thread`.